`iat` and `exp` are checked individually and as a pair when Workload Identity Federation on Claude Platform verifies a JWT. `iat`, the issue time, must not lie in the future. `exp`, the expiry time, must lie in the future. The difference `exp` minus `iat` is the token's lifetime and cannot exceed the issuer's configured maximum, which is 1 hour by default and adjustable for each issuer in the Claude Console. For clock skew, Anthropic applies a 30-second leeway to `exp`, `nbf` and `iat`.